**Did Claude write a new file or one that was already there?**

When Claude runs a `create` command in the Claude API code execution tool's sandbox, the result states whether that path already held a file. A value of `false` in `is_file_update` means it did not:

```json
{
  "type": "text_editor_code_execution_create_result",
  "is_file_update": false
}
```

Reading a file yields a different set of details: its type, its text, the number of lines, the starting line and the total line count. Those arrive as `file_type`, `content`, `num_lines`, `start_line` and `total_lines` in a `text_editor_code_execution_view_result`.